**The `"thinking.type.enabled" is not supported` error on Claude Opus 5.6**

This 400 error comes from the Claude Messages API when a request to Claude Opus 5.6 includes a thinking budget, written `thinking: {"type": "enabled", "budget_tokens": N}`. That form is used on models such as Claude Opus 4.6, Claude Opus 4.5 and Claude Opus 4.1. The full message names the two settings to use instead:

```text
"thinking.type.enabled" is not supported for this model. Use "thinking.type.adaptive" and "output_config.effort" to control thinking behavior.
```